`kind`, the value that accompanies a pattern word in the Claude API's diagnosis header for a preserved-thinking prefix break, is part of the dependable way to recognize summary-plus-tail compaction. Look for `blocks_removed` or `blocks_replaced`, and read it together with the attribution lines that the `prefix_diff.py` script prints. The pattern word alone falls short: depending on how much was removed, the same code path reports `tail_kept`, `compaction_summary`, or `unknown` with `kind=blocks_replaced` on different conversations.